**Can I point the MCP tunnel proxy at my own certificate file paths with `gateway.config.tls.cert_file` in the Helm values?**

No, that setting would have no effect. Anthropic's Helm chart for MCP tunnels (research preview on Claude Platform) always sets three proxy fields itself: `listen_addr`, `tls.cert_file` and `tls.key_file`. The other fields under `gateway.config.*` pass through to the proxy configuration file; `upstream.allowed_ips`, `log_level` and `upstream.tls` are the common adjustments.

To supply your own server certificate, use the mode without programmatic access (`setup.enabled: false`). Store it in a Kubernetes Secret with the keys `tls.crt` and `tls.key`, and name that Secret in `external.serverCertSecretName`.